**Two requests, one turn: reading a Claude weather exchange**

```text
User:      What's the weather in Paris?
Assistant: [thinking] [tool_use: get_weather]
User:      [tool_result: 20°C, sunny]
Assistant: [thinking] [text: It's 20°C and sunny in Paris.]
```

Four messages appear above, sent over two Claude API requests, yet nothing ends until the final text. The second user message holds only a tool result, so it continues the response in progress. Either of the two `thinking` blocks, which hold Claude's reasoning, could be absent, since Claude (Claude Sonnet 5.6 is one supported model) decides for each request whether to think. This whole exchange is a tool loop, and it counts as one assistant turn.